**nginx config for cross-origin isolation on a Zoom Meeting SDK Web app?**

Put two `add_header` directives inside the `location /` block, each ending in `always`. This is the configuration given in the Meeting SDK Web reference of the partner-built Zoom plugin in Anthropic's knowledge-work-plugins repository:

```nginx
server {
    location / {
        add_header Cross-Origin-Opener-Policy "same-origin" always;
        add_header Cross-Origin-Embedder-Policy "require-corp" always;
        # ... other config
    }
}
```

The first line sets the opener policy to `same-origin` and the second sets the embedder policy to `require-corp`. Together they provide cross-origin isolation, which SharedArrayBuffer, the web API for shared memory in JavaScript, requires.